# How to stream one participant's video with Zoom RTMS

In the single-individual-video mode of Zoom RTMS, a backend chooses whose camera it receives. These steps come from the RTMS lifecycle guide in the partner-built Zoom plugin (anthropics/knowledge-work-plugins). They involve both RTMS WebSockets: signaling for control and media for data.

**Find out who is on camera.** The signaling socket sends events with a `participants` list. Event type 8 is PARTICIPANT_VIDEO_ON and event type 9 is PARTICIPANT_VIDEO_OFF. A Set of user IDs updated from them shows which participant streams are subscribable right now:

```javascript
const activeVideoUsers = new Set();

function handleEventUpdate(msg) {
  const eventType = msg.event?.event_type;
  const participants = msg.event?.participants || [];

  if (eventType === 8) {
    for (const participant of participants) activeVideoUsers.add(participant.user_id);
  }

  if (eventType === 9) {
    for (const participant of participants) activeVideoUsers.delete(participant.user_id);
  }
}
```

**Subscribe to one person.** Send VIDEO_SUBSCRIPTION_REQ, message type 28, on the signaling socket:

```javascript
signalingWs.send(JSON.stringify({
  msg_type: 28,
  user_id: userId,
  subscribe: true,
  timestamp: Date.now()
}));
```

Subscriptions do not accumulate. Only one participant stream is active at any time, and a newer successful subscription takes the place of the previous choice.

**Decode what arrives.** Video comes in on the media socket as `msg_type` 15 with base64-encoded `content`, which is decoded before processing:

```javascript
const videoBuffer = Buffer.from(msg.content, 'base64');
processVideo(videoBuffer, msg.user_name, msg.timestamp);
```

Audio (14) and screen share (16) are decoded the same way. Transcript (17) and chat (18) need no decoding, because their `msg.content` is already text.